**A single cache miss during a remote MCP reconnect in Claude Code**

When a remote MCP server loses its connection and reconnects on its own, a Claude Code session without tool search normally keeps its prompt cache, since that server's definitions in the request don't change. One invalidation is still possible. A request that goes out during the reconnection can gain an extra tool that the conversation had not listed before, which alters the set of tool definitions. It happens once, because the tool stays in the list from then on. That tool is `WaitForMcpServers`.